`ThinkingConfigAdaptive`, `ThinkingConfigEnabled` and `ThinkingConfigDisabled`, the three `ThinkingConfig` classes that configure extended thinking in the Python Agent SDK, are `TypedDict` classes. At runtime their values are plain dicts, even when they are created with constructor syntax. Fields are therefore read with square brackets, as in `config["budget_tokens"]`, and attribute access fails.

```python
from claude_agent_sdk import ThinkingConfigEnabled

config = ThinkingConfigEnabled(type="enabled", budget_tokens=20000)
print(config["budget_tokens"])  # 20000
# config.budget_tokens would raise AttributeError
```